**Go SDK, message thread helper: is calling `Send()` without messages a bug? A coworker left one in our code.**

It's probably deliberate. In the Claude SDK helper for message threads (beta), a send with no messages has two defined uses. First, it resumes a response that stopped with `pause_turn`. Second, it resends a turn whose stream ended partway through a response. That second use matters because the helper never retries an interrupted stream by itself: without the empty call, the next turn builds on the finished blocks and text that the helper kept. If the dropped stream involved a strict tool or a JSON output format, start a new thread that leaves out the response. The method is `Send()` in Go and C#, `send_message()` in Ruby, and `send()` in the other languages.